**Q: Can a tool draft my initial Claude prompt for me? I know the task (sorting support emails by topic) but I haven't written a single instruction yet.**

Yes. Anthropic provides a prompt generator notebook for developers who have no first draft. It is the metaprompt recipe from the Claude Cookbook, stored as `misc/metaprompt.ipynb` in the `anthropics/claude-cookbooks` repository. Anthropic links to it through Google Colab:

https://colab.research.google.com/github/anthropics/claude-cookbooks/blob/main/misc/metaprompt.ipynb

What you get from it is a draft to improve. Anthropic's prompt engineering guide assumes you arrive with three things: clear success criteria, ways to test empirically against them, and a first draft prompt. The metaprompt recipe supplies the third item, so for your email sorter you still need to define what success means and how you will test for it.